**Q: Before I ship, I want the exceptions list. Which model and platform combinations don't support the Messages API?**

Anthropic lists none. Support for the Claude Messages API comes down to a single status, Available, and it applies to all models. That same status covers each supported platform: the Claude API, Amazon Bedrock, Amazon Bedrock (bedrock-runtime), Claude Platform on AWS, both the Anthropic managed and Google managed variants of Claude Models on Google Cloud, and Microsoft Foundry. No model is singled out as excluded, and no platform carries a different status. One related caveat concerns data handling and has nothing to do with availability: the Messages API is eligible for zero data retention, but restrictions apply to Covered Models.